validate-frontmatter.sh, an example script in the testing guide of the command-development skill in Anthropic's plugin-dev plugin, begins by extracting the YAML frontmatter from a Claude Code slash command file with two `sed` calls. If the extraction yields nothing, the script prints "No frontmatter to validate" and exits with status 0, so a file with no frontmatter is not treated as a failure.

```bash
FRONTMATTER=$(sed -n '/^---$/,/^---$/p' "$COMMAND_FILE" | sed '1d;$d')

if [ -z "$FRONTMATTER" ]; then
  echo "No frontmatter to validate"
  exit 0
fi
```